**System message vs. top-level `system`: is one safe for a community-edited file?**

*I figured the danger was only the `system` field, so I send the shared `AGENTS.md` as a `role: "system"` message instead.*

Neither is safe. Claude follows a system message as your own instruction, so whoever edits that file would be speaking with your authority. Text that other people can edit, and that your user wouldn't expect Claude to trust, stays out of system messages, out of a user message's text and, for new conversations, out of top-level `system`. Deliver it in a `tool_result` block. This is a safety fix, and new Claude API conversations should begin that way. Conversations already running need separate handling: removing a file from their `system` or opening message invalidates all earlier thinking.